**Q: My Zoom bot gets into the meeting fine but can't start raw recording. I suspect an ordinary participant needs extra rights for that. Am I on the right track?**

You are. According to the "Transcription Bot (Linux)" guide in the partner-built Zoom plugin for Claude, a Meeting SDK bot needs host or co-host status, or a recording token, to start raw recording. The guide's C++ code checks this before trying:

```cpp
SDKError can_record = record_ctrl->CanStartRawRecording();
if (can_record != SDKERR_SUCCESS) {
    std::cerr << "[ERROR] Cannot start raw recording: " << can_record << std::endl;
    std::cerr << "Need: host/co-host OR recording token" << std::endl;
    return;
}
```

When `CanStartRawRecording()` returns anything other than `SDKERR_SUCCESS`, the bot logs the error code and the requirement, then returns without calling `StartRawRecording()`. The `record_ctrl` pointer comes from `GetMeetingRecordingController()`.